Stating a figure, a term or an order fact without first reading it is a problem the `anthropics/commerce-agents` reference addresses with a prompt rule linking each one to a tool result from that conversation, graded by eval cases. The evals themselves are not whole-conversation cases. They start from constructed state, run one turn, use code graders and include a replay gate, which is also the answer for an agent with no suite. In the commerce-builder Claude Code plugin, this falls to the commerce-evals skill and the `/author-commerce-evals` command.